A state Medicaid site may refuse curl with a 403, and a policy PDF may sit one click deeper than the crawl went. The state-policy configs (`<state>.json`) in the fraud-detection skill of Anthropic's healthcare plugin record both situations. A PDF needing that deeper click gets `null` instead of its real href in the document's `url` field. A 403 from curl means `"browser"` rather than `"curl"` goes in the config's `fetchVia` field.